**`cagt_` IDs exist in events, not in API responses**

`cagt_` is the prefix of the agent ID, the identifier that Claude Tag's Activity Feed events use for a Slack channel or workspace. No response of the beta Claude Tag API contains it. The `ccr_agent_slack_binding_created` event, if the feed recorded one, supplies the mapping: the agent ID is in `agent_id`, and Slack's own IDs are in `slack_team_id` and `slack_channel_id`. For a workspace, `slack_channel_id` is empty.